**Q: I already handle `active-share-change` in my Zoom Video SDK web app. What can I listen to for things that happen mid-share, like the presenter switching windows or the picture changing size?**

The Zoom plugin's screen-share guide shows three more events for such changes. `share-content-change` fires when the shared content changes, for example when the user switches windows, and carries `payload.userId`. `share-content-dimension-change` reports `payload.width` and `payload.height`, which you can use to resize the container showing the share. `share-privilege-change` fires when the share privilege changes and carries `payload.privilege`.

```javascript
client.on('share-content-change', (payload) => {
  console.log('Share content changed for user:', payload.userId);
});

client.on('share-content-dimension-change', (payload) => {
  console.log('Share dimension:', payload.width, 'x', payload.height);
});

client.on('share-privilege-change', (payload) => {
  console.log('Share privilege:', payload.privilege);
});
```